**Exit code 2 with JSON that fails schema validation**

Exit code 2 keeps its blocking effect in Claude Code even when the hook's stdout contains JSON that fails schema validation. Claude Code does three things in that case. It blocks the action on events that can block, it uses the hook's stderr as the blocking reason, and it records the validation failure in the debug log. A mistake in a hook's JSON output therefore does not let the action through, provided the hook exits 2.